**Q: What are my options for controlling which threads handle async Claude streams in the Anthropic Java SDK, and is there a trap I should know about?**

There are two levels. For one call, give `subscribe()` an executor as its second argument. For every stream on a client, set `streamHandlerExecutor` on the builder.

```java
// One call (client is an AnthropicClient, params a MessageCreateParams)
Executor executor = Executors.newFixedThreadPool(4);
client.async().messages().createStreaming(params).subscribe(
    chunk -> IO.println(chunk), executor
);
```

```java
// Whole client
AnthropicClient client = AnthropicOkHttpClient.builder()
    .fromEnv()
    .streamHandlerExecutor(Executors.newFixedThreadPool(4))
    .build();
```

The trap involves `completionExecutor`, which sets the executor that starts async requests and processes their responses. Never give it the same bounded executor that you gave `streamHandlerExecutor`. An async stream keeps its thread until the stream ends, so a handful of streams could occupy every thread and delay all other async calls.